**Q: I figured sending a message from the terminal would wake up an old Claude Code cloud session that was archived. It got rejected. Is there a trick?**

An archived cloud session doesn't take new messages. When you target one with `claude --cloud <session-id>`, for example with this command:

```bash
claude -p "your message" --cloud <session-id>
```

Claude Code answers with `cloud session <id> is archived and cannot accept new messages`. The message means the session has been archived, which differs from `Session not found: <id>`, the error for an ID or URL that matches nothing you can access. Start a new session and give it the task you meant to send.